Holding a freshly issued admin API key, a contractor has no idea which address to call for his agency's Claude for Government token counts and cost estimates.

The Analytics API (beta) lives on the Claude for Government host, which is the domain name in the address of the organization admin portal. It takes GET requests at two paths:

* `/gateway-api/v1/organizations/analytics/usage` for token usage
* `/gateway-api/v1/organizations/analytics/cost` for estimated cost

He doesn't have to assemble the address himself. In the organization admin portal, **Settings > Admin API keys** has a part called **Calling the Analytics API**, where the full address and a sample curl command can be copied. Whichever path he calls, the request carries the key in `x-api-key` and, while the API is in beta, the header `anthropic-beta: analytics-usage-cost-2026-08-24`.